Kenji, an identity engineer, maintains the SCIM provisioning that keeps user records synced from his company's identity provider to its Claude Enterprise organization. An Owner asks him to make Claude usage reportable by department, and he wonders whether his update requests need a new format.

They don't. Claude smart reports can filter on department and cost center, and user creation and updates use the existing structure with those two attributes added. This PATCH request sets both through the SCIM enterprise extension:

```
{
  "schemas": ["urn:ietf:params:scim:api:messages:2.0:PatchOp"],
  "Operations": [
    { "op": "replace", "path": "urn:ietf:params:scim:schemas:extension:enterprise:2.0:User:department", "value": "Finance" },
    { "op": "replace", "path": "urn:ietf:params:scim:schemas:extension:enterprise:2.0:User:costCenter", "value": "CC-1234" }
  ]
}
```

The value sent is what appears in the filter, so this user's department shows as "Finance" and the cost center as the code "CC-1234." Once values are flowing, they become filter options when someone creates a new report.